Picture three sessions running on an agent in Claude Managed Agents (beta) at the moment the agent is retired. All three carry on, but a fourth session cannot be created with a reference to that agent. The agent itself stays read-only from then on, and nothing brings it back, since it has reached its terminal state and cannot be unarchived. This is the behavior of ArchiveAgent, `POST /v1/agents/{agent_id}/archive`, exposed as `client.beta.agents.archive` in the Python and TypeScript SDKs. Code that still creates sessions from that agent ID needs a different agent afterward.